**Q: What happens in a Schwab read when some of the data doesn't come through, like a rejected account or a long list that's cut off?**

Both cases get reported in the read's `notes`. Schwab tools that take several accounts list any account they couldn't read under `invalidAccounts`. The Schwab read rules in Anthropic's Claude for Financial Advisors plugin tell Claude to name those accounts in `notes` by masked number and never to fill their fields from another account.

Lists need care because some come back one page at a time. Claude is told to read every page before filling a field from a list, and to say in `notes` if a page couldn't be read.